**Q: Can an MCP client register something like `https://192.168.1.5/hook` as its webhook callback?**

Expect a rejection unless the server has been set up to permit it. To prevent SSRF (server-side request forgery, where a server is tricked into calling internal addresses), the MCP Events extension (SEP-3415, 2026-10-05) says that servers MUST validate callback URLs. They SHOULD reject URLs whose resolved IP is not globally routable per the IANA IPv4 and IPv6 Special-Purpose Address Registries, unless explicitly configured to allow them.

Illustrative ranges are `127.0.0.0/8`, `10.0.0.0/8`, `172.16.0.0/12`, `192.168.0.0/16`, `169.254.0.0/16`, `::1`, `fc00::/7` and `fe80::/10`. Your address falls within `192.168.0.0/16`. Servers MAY additionally keep an allowlist of permitted callback URL patterns.